**Q: Our team opens a new Slack channel for every project, and someone has to set Claude up in each one by hand. What exactly is Claude Tag, and can this be automated?**

Claude Tag is Claude acting as a teammate inside Slack. A person mentions Claude in a channel, and Claude replies in the thread.

The automation you want is the Claude Tag API, a beta for Claude Enterprise organizations. It lets your own systems change and audit Claude Tag's settings for Slack channels and workspaces, and control what Claude can access in them. Your case is a typical one: each project channel needs different instructions, so a script can store those instructions when the project starts, with no manual configuration.